Microsoft Foundry (hosted on Azure) provides Claude's computer use tool, the screenshot, mouse, and keyboard interface to a desktop, through the Messages API. It is available for seven models: Claude Opus 5.5, Claude Opus 5, Claude Opus 4.8, Claude Sonnet 5.6, Claude Sonnet 5.5, Claude Sonnet 5, and Claude Haiku 5.5. Claude Haiku 4.5 is the single model in beta. Microsoft Foundry (hosted on Anthropic) is a different platform entry and supports a longer list of models.